**What should I expect on the stream after interrupting a Managed Agents session and queuing a new message behind the interrupt?**

In Claude Managed Agents (beta), the order goes like this. First, the agent applies the interrupt. Next, your `user.interrupt` event shows up on the event stream, and a `session.status_idle` event closes the turn that was cut short. Finally, the agent opens its next turn with the `user.message` that you placed after the interrupt.

One case can change this picture. Interrupting doesn't end open workflow runs, and a running one can hold the session in `running`, so the idle event might not arrive.